The CloudTrail Management event class covers seven kinds of operation on Claude Platform on AWS: workspace, external key, telemetry destination, compliance, vault, webhook, and rate limit increase request operations. AWS CloudTrail logs these by default. That sets them apart from Data events such as inference, which need explicit logging configuration. Vault and webhook operations belong in the Management group even though other Claude Managed Agents operations do not.